**Q: The other side still hasn't uploaded half of what we need. Can Claude help me ask for it through Intralinks, or can it only read what's already there?**

It can help you ask. The Intralinks DealCentre AI MCP (Model Context Protocol) server, available through the Claude marketplace, supports creating document requests, which its listing also calls DRLs. Their stated purpose is to chase down missing materials from counterparties. This belongs to the connector's transaction-management side, along with reviewing document activity on advisor-side deals and submitting or proposing due diligence questions on buyer-side deals. Among the server's ten tools is one named `create_document_request`, so the connector does more than read existing data room contents.